**Q: I've used Claude Code for a while, and my habit is to keep a second terminal open and run `git diff` every so often to check on Claude. I heard the `/diff` panel makes that unnecessary. Is that right?**

Yes, that is how Anthropic's changelog presents it. With Claude Code in fullscreen mode, toggling `/diff` opens a panel next to the conversation that shows your uncommitted changes as Claude edits. Anthropic says this lets you "review what Claude is doing while it does it and catch a wrong turn early, without switching windows or running git diff." The review happens during the work, in the same window as the conversation, and fullscreen mode is the condition.